**Input requests on an MCP task are not obligatory to fulfill**

Input requests are the server's asks for more information, such as an elicitation, returned by `tasks/result` when a task is in state `input_required`. In the persistent, Tasks-based workflow of Model Context Protocol SEP-2322 (Multi Round-Trip Requests, Final, created 2026-02-03), a client MAY choose not to fulfill them. A client that makes this choice can cancel the task. The SEP describes the accepted design, and the current specification holds the authoritative requirements.